**Q: I want to switch a Claude API key off from code. I assumed I'd send `"status": "disabled"`. Is that right?**

The parameter is right, but `"disabled"` is not among its values. On the Claude API's beta Update API Key endpoint, `POST /v1/organizations/api_keys/{api_key_id}`, the `status` body parameter sets the status of an organization's API key, and the allowed strings are `"active"`, `"archived"` and `"inactive"`. The parameter is optional and also accepts null. This request sets a key to inactive, where `$API_KEY_ID` holds the key's ID:

```bash
curl https://api.anthropic.com/v1/organizations/api_keys/$API_KEY_ID \
    -H 'Content-Type: application/json' \
    -H 'anthropic-version: 2026-10-21' \
    -H "Authorization: Bearer $ANTHROPIC_API_KEY" \
    -d '{"status": "inactive"}'
```